**Q: My MCP client already displays the whole link before opening it. Anything else worth doing against lookalike addresses?**

Yes, there are two recommended measures. The Model Context Protocol 2026-07-28 specification covers them under URL mode elicitation, where a server asks the client to send the user to an external URL. Clients SHOULD highlight the domain of the URL, which mitigates subdomain spoofing. They SHOULD also show warnings for ambiguous or suspicious URIs, such as those containing Punycode.

Both support the requirement that clients handle URLs carefully so users don't unknowingly click malicious links. They add to the mandatory rules: show the full URL, never pre-fetch it automatically, and open it only with explicit user consent.